**Q: We're rolling out Claude Tag and our on-call folks keep asking whether it can see PagerDuty. What does hooking it up actually get us, and whose PagerDuty login does it use?**

Once an admin connects PagerDuty to Claude Tag, Claude can read your incidents and on-call schedules while the team does incident work. That ability applies in any channel where the PagerDuty connector is turned on.

As for the login, Claude doesn't borrow anyone's. It connects to PagerDuty with a credential of its own, an API key that an admin generates in PagerDuty and enters when adding the connector under Organization settings > Claude Tag > Claude's connectors.